**Which platforms let a managed agent use MCP servers?**

Teams building on Claude Models on Google Cloud (Anthropic managed), Claude Platform on AWS, Amazon Bedrock or the Claude API can all connect an agent to Model Context Protocol (MCP) servers. On every one of those four platforms the availability level is beta. The capability is the MCP connector of Claude Managed Agents, and the beta header that goes with it has the value `managed-agents-2026-04-01`.